**Q: Hi! I'm about to create my first Claude deployment in Microsoft Foundry, and my app leans on the Files API and Agent Skills. Does the hosting choice matter?**

It does: pick Hosted on Anthropic. Foundry offers two hosting options, and four features work only on deployments hosted on Anthropic: code execution, Agent Skills, programmatic tool calling, and the Files API. A request that uses any of them against a deployment hosted on Azure returns `400 Bad Request`, and that error is by design.

Watch the deploy dialog. **Default settings** configures Hosted on Azure for models offered both ways, so select **Custom settings** and pick the **Model version** labeled with Anthropic hosting. Claude Code handles the difference itself: it detects Azure-hosted deployments and adapts its feature set automatically.